`ant @completion bash` and `ant @completion fish` generate shell completion scripts for the `ant` CLI, Anthropic's terminal tool for the Claude API. Each output is redirected to a location specific to its shell. Bash's script is saved as `/etc/bash_completion.d/ant`, and the fish script goes to `~/.config/fish/completions/ant.fish`:

```bash
ant @completion bash > /etc/bash_completion.d/ant
ant @completion fish > ~/.config/fish/completions/ant.fish
```

Run the line that matches the shell in use.